**I thought none of Anthropic's roles could permanently erase anything in our EFS bucket. Right?**

That's true under `slab/`, where the bucket policy denies version deletes to everyone, but not across the whole bucket. In a customer-owned Amazon S3 bucket for Enterprise Frontier Safeguards (EFS, in beta), some roles do have permanent-delete rights:

- The media-erasure role can permanently delete object versions under `media/`.
- The transcripts and review roles can permanently delete Transcripts, Safety Cases, summaries, and Safety Notices.

One category is out of reach for the transcripts and review roles: your team's responses. Those two roles can't permanently delete them, even though they can permanently delete a Safety Case or a Transcript.